Every placeholder in a practice profile should reflect a deliberate choice by the user to skip, not a question that scrolled past. To ensure that, open items are listed before the profile is saved, with particular attention to missing seed documents (uploads such as an issues memo or minutes) for each active practice module, and the user decides whether to fill them now or leave them. This ban on silent gaps is set for Claude by the corporate-legal plugin's `cold-start-interview` skill in Anthropic's claude-for-legal repository.